**Troubleshooting: a university email no longer opens an existing Claude account**

*Symptom.* A student or faculty member has a Claude Free, Pro, or Team account registered to a university email address. The university runs Claude for Education with single sign-on (SSO), and the person can no longer get into the older account.

*First check: is the person in the SSO application?* When SSO is enforced on a Claude for Education account, existing users with a university email split into two groups: people the university has added to its SSO application, and people it has not added. The lockout described here affects the second group.

*Second check: is "Enforce SSO for Claude.ai" enabled?* For a person outside the SSO application, this setting decides the outcome.

- With the setting off, the existing Free, Pro, or Team account is still reachable. The person should log in with the "Continue with email" option.
- With the setting on, the person cannot access the existing account, because they are unable to log in via SSO.

*Has the account been deleted?* No. An account blocked by "Enforce SSO for Claude.ai" is not deleted; it can no longer be accessed.

*Where to ask for help.* An individual Claude for Education user has two support paths: self-serve in the Claude Help Center (support.claude.com), or escalate the question through the university's support channels. Anthropic Support directly assists the account's Primary Owners and Owners.